**The Claude Design check says "It's too large. Make it smaller." but doesn't name any files. What am I supposed to delete?**

That message means the design system as a whole is too large to move from standalone Claude Design (claude.ai/design) to Claude, so the check card shows it in place of a file list. Remove files you don't need, then run the check again. The uploads folder is an easy place to begin trimming, since it often holds duplicate files. You're ready to move once the card says "Nothing found in the way."